**Q: I know the class is something like RateLimitError, but what prefix or package do I put in front of it? Our repo calls Claude from five languages.**

The Anthropic SDKs expose their exception classes under these prefixes:

| Language | Location | 429 example |
|---|---|---|
| Python | `anthropic.*` | `anthropic.RateLimitError` |
| TypeScript | `Anthropic.*` | `Anthropic.RateLimitError` |
| Java | `com.anthropic.errors.*` | `com.anthropic.errors.RateLimitException` |
| Ruby | `Anthropic::Errors::*` | `Anthropic::Errors::RateLimitError` |
| PHP | `Anthropic\Core\Exceptions\*` | `Anthropic\Core\Exceptions\RateLimitException` |

Ruby and PHP keep these classes in a dedicated errors namespace. Developers who translate the Python or TypeScript form literally end up with a bare `Anthropic::RateLimitError`, which is wrong in Ruby. The `Errors` segment has to be there.